**Q: MCP working group: who can force a formal vote?**

In a Model Context Protocol (MCP) working group, a formal vote is triggered in either of two ways. The first is a block: a WG Member, meaning a sustained contributor who holds that group-level tier, blocks a proposal during the lazy consensus period, the window in which a proposal is accepted unless someone objects by the deadline. The second is a request, which can come from a Lead or from three or more WG Members.

A Lead's request is enough alone. WG Members who want a vote without blocking need at least three of them asking, so a request from two does not trigger one.